**Scope of `sandbox.allowUnsandboxedCommands`**

`sandbox.allowUnsandboxedCommands`, the Claude Code key that lets Claude retry commands outside the sandbox, can go in any settings file: user (`~/.claude/settings.json`), project (`.claude/settings.json`), local (`.claude/settings.local.json`), or managed settings deployed by an organization. A `false` in user settings, in the `--settings` flag, or in managed settings overrides a project's `true`. For user settings, that override requires Claude Code v2.1.285 or later.